Lena is hand-writing data models for a Model Context Protocol (MCP) integration at a veterinary clinic. She needs shapes for three moments: the server's questions about a pet, the receptionist's answers, and the signal that an appointment cannot be booked yet. She has started inventing her own names for them.

The MCP 2026-07-28 specification already defines these as the three core types of the Multi Round-Trip Requests (MRTR) pattern, in which a server asks for more input and the client retries. `InputRequests` is a map holding the server's requests to the client. `InputResponses` is a map holding the client's answers, under matching keys. `InputRequiredResult` is the result that signals more input is needed before the request can be completed, and it may carry an `InputRequests` map in its optional `inputRequests` field. Lena's three models should follow these types.